**Resumable Messages (beta): the incomplete block is left out**

Resumable Messages, in beta on the Claude Messages API, lets a single turn span several requests. When a request enables it and the response is truncated, `content` excludes the block that was incomplete. Code that collects text from `content` and then sends "Please continue from where you left off." never captures that partial block, so the joined result can have gaps. Such requests should follow the steps for resuming a turn in Resumable Messages.